**Q: I'm new to administering Claude Code. If we deploy the HIPAA settings example, will developers keep the custom skills and commands they've written?**

They won't. The example sets `strictPluginOnlyCustomization`, which stops developers' own skills, commands and agents from loading. Bundled skills and built-in agents still load.

Developers also lose the `/goal` command, which can't run while `allowManagedHooksOnly` is set. That key is one of those that make hooks come from managed settings. The example's README in the anthropics/claude-code repository lists both losses under "What developers lose" and advises telling developers about such changes before you deploy.